A procurement agent downloads a price list, and you want Claude to analyze it afterward with shell commands. You need to tell Claude that the file has arrived and where it sits.

In the browser use tool (`browser_toolset_20260801`), add a `download_completed` entry to `state_changes` in the `browser_state` block, on the result of whichever call is running when the download completes:

```json
{
  "type": "download_completed",
  "download_id": "dl-1",
  "url": "https://example.com/pricing/price-list.csv",
  "path": "/home/user/downloads/price-list.csv",
  "size_bytes": 48213
}
```

`download_id`, which you assign, and `url` are always present, while `path` and `size_bytes` are optional. Include `path` only when another tool in the same environment, such as the bash tool or the `file_upload` member, can read the file there. If your browser saves files somewhere no other tool reaches, omit `path`, and `download_id` is the download's only identifier.